**Q: The compiler accepts `hookSpecificOutput` with only the event name for my `FileChanged` hook, but rejects the same thing for `WorktreeCreate`. Why?**

The TypeScript Agent SDK types those outputs differently. For `FileChanged` and `CwdChanged` hooks, the one extra field in `hookSpecificOutput` is `watchPaths`, an optional array of strings, so leaving it out is fine. For `WorktreeCreate`, the `worktreePath` string is required whenever you return `hookSpecificOutput` for that event.

```typescript
// WorktreeCreate: worktreePath must be present
return {
  hookSpecificOutput: {
    hookEventName: "WorktreeCreate",
    worktreePath: "/tmp/worktrees/feature-a",
  },
};
```

A `CwdChanged` hook, by comparison, can return `{ hookEventName: "CwdChanged", watchPaths: ["/repo/.env"] }` or omit `watchPaths`.